A flaky authentication bug has resisted Arjun for days. He wants to hand it to a Claude Agent SDK agent that reasons carefully, yet he doesn't want it looping all afternoon.

Two options address this. `max_turns=30` in Python, or `maxTurns: 30` in TypeScript, caps the turns (passes through the agent loop) to prevent runaway sessions. Setting `effort` to `"high"` asks for thorough reasoning, suited to complex debugging.

```python
from claude_agent_sdk import ClaudeAgentOptions

options = ClaudeAgentOptions(
    max_turns=30,
    effort="high",
)
```

If the agent reaches the cap before finishing, the result message has subtype `error_max_turns` and no `result` field. It still carries `session_id`, so Arjun can resume that session by its ID with a higher turn limit, and the earlier context is restored. A single-shot `query()` raises after yielding that error result, so his loop needs a try block.